**Q: We have an invention to protect. Can the ip-legal plugin draft the patent claims, or give us an opinion of counsel?**

No to both. The ip-legal plugin in Anthropic's claude-for-legal repository intentionally stays out of drafting patent claims and offering an opinion of counsel. Its cold-start-interview skill, the setup interview that learns your IP practice, tells Claude: "Don't draft patent claims or offer an opinion of counsel. This plugin is intentionally out of those zones."

If you ask for either one, the skill tells Claude to route you to a patent attorney or prosecutor. The exclusion is a deliberate limit on the plugin's scope.